Picture a user who hands a job to a Claude agent and has a use only for the completed answer. An early first line of text does not end that user's wait, because the remaining model calls and tool runs still have to happen. For agents and chats of this kind, the `/claude-api latency-optimize` workflow assumes by default that the wait to shorten is the whole task's time.